`external_key_ids` is an optional map inside `cmek` when `type` is `"enabled"` in the Claude API's beta Update Google-Managed Project Data Controls endpoint. That form turns the customer-managed encryption key control on, or changes its keys while it is on. The map is keyed by region code, such as `us` or `eu`. An External Key ID (`ekey_...`) sets a region's key, `null` removes it, and an omitted region keeps its key. At least one region must have a key while the control is on.

```json
{
  "cmek": {
    "type": "enabled",
    "external_key_ids": { "us": "ekey_01SDCCSbTxrXDpWc1phhtcfK" }
  }
}
```